**I pointed `language` in Claude Code's `spellcheck` setting at the full path of my dictionary file, and it had no effect. Why?**

The `language` field takes a dictionary name, written in the form your checker (aspell, hunspell, or ispell) uses, such as `en_GB`. It doesn't take a file location. Claude Code ignores any value that isn't a plain dictionary name, including a path or a name with spaces, and the checker then uses its default dictionary. That is what happened with your path.

Replace it with the name alone:

```json
{
  "spellcheck": {
    "enabled": true,
    "language": "en_GB"
  }
}
```

The checker must have that dictionary installed, so install it or name one you already have.